**`analyze_form.py`: two ways to mention it**

`analyze_form.py` is an example utility script in an Agent Skill that extracts form fields from a PDF. How the Skill's instructions word a mention of it signals what Claude should do:

- "Run `analyze_form.py` to extract fields" means execute the script.
- "See `analyze_form.py` for the extraction algorithm" means read the script as reference.

Execution is the more common case and is preferred for most utility scripts, while reading suits complex logic.